**Q: Our MCP server sits behind a load balancer that pins clients with a cookie. Can the MCP Inspector hold on to cookies so that my requests reach the same backend?**

It can. Set `cookieJar` to `true` in that server's catalog entry; the default is `false`. The field applies to Streamable HTTP and SSE servers, and it keeps an in-memory cookie jar for the connection, which is meant for load balancers that route by cookie affinity.

```json
"my-server": {
  "type": "streamable-http",
  "url": "https://api.example.com/mcp",
  "cookieJar": true
}
```

The cookies last for one connection, so a new connection starts without them. They are never written to disk and never sent to another origin.